Anthropic's article "Don't let infrastructure slow down your agent build," dated December 14, 2026, reports what the company heard when it asked 15 of its forward deployed engineers about their recent deployments. Of those 15, 14 said that the infrastructure the agent needed wasn't in place when work began. The article cites two examples of the wait: data access took about five months on one project, and production MCP servers (the servers through which an agent reaches a company's systems) took about two months on another.